**Q: Some names in my sheet show junk like `Ã©` where an accented letter should be, and a few cells say `#N/A`. Does clean-data-xls look for that sort of thing?**

Both are on its detection list. Garbled characters of that kind are called mojibake, and the clean-data-xls skill in Anthropic's anthropics/financial-services repository files them under encoding issues, giving `Ã©` and `â€™` as examples. Non-printing characters belong to the same encoding category. Error values are a separate category, in which the skill has Claude look for `#REF!`, `#N/A`, `#VALUE!` and `#DIV/0!`. Mojibake repair is also the skill's example of a fix with no sensible formula equivalent, so overwriting in place is allowed there.